The `skills` array in a Create Agent response (`POST /v1/agents`, Managed Agents beta of the Claude API) describes each skill with a `skill_id`, a `type` and a `version`. The `version` is a string in the sample response. That sample lists one Anthropic skill, `xlsx`, with type `anthropic`, and one custom skill with type `custom`.

```json
"skills": [
  {"skill_id": "xlsx", "type": "anthropic", "version": "1"},
  {"skill_id": "skill_011CZkZFNu9hAbo3jZPRgTmx", "type": "custom", "version": "2"}
]
```